To cut costs, a home renovation estimator leaves prompt caching off for short chats and adds it to the request once a homeowner passes ten turns. Since adopting server-held conversations, the eleventh turn fails with a 400.

In a message thread (the Messages API beta that stores a conversation so later requests send only new messages), top-level `cache_control` is a fixed field. Its value must match on every request, and a change returns `thread_fingerprint_mismatch`. Threads also cache nothing by themselves, so the choice belongs at the start. With Anthropic's SDK thread helper, the setting is optional at creation and caches each turn. Python, `anthropic` 2.2.0 or later:

```python
import anthropic

client = anthropic.Anthropic()
thread = client.beta.messages.thread(
    model="claude-opus-5-6",
    max_tokens=16000,
    cache_control={"type": "ephemeral"},
    system="You estimate renovation costs.",
)
```

The TypeScript spelling is `cache_control: { type: "ephemeral" }`.